The ledger of the openshell-policy quickstart in Anthropic's claude-quickstarts repository, its audit log, does not contain refusals other than a stop. The `resume` command exits 0 whether or not it freed anything. Sandboxes are never deleted, and the architecture document suggests that the audit collector could follow only running sandboxes and let go of a stream once a stopped sandbox has drained.